**Is Travelers only using AI for the coding step of software work?**

No. Anthropic's case study says Travelers is integrating AI throughout the software development lifecycle, meaning the full sequence of stages a piece of software passes through. It names five of them: discovery, design, build, test and deployment. Building is one stage of the five, and the case study introduces this lifecycle work with "among other things," so it is not presented as the whole of Travelers' AI use. Separately, the case study says Claude supports faster prototyping and smarter analysis across the Travelers enterprise.